A contracts manager at a logistics company gets a supplier's NDA with one term the team dislikes. Her first instinct is to paste in the company's own paragraph, and she wonders how much of the other side's text to touch.

The nda-review skill in Anthropic's commercial-legal plugin (GitHub repository anthropics/claude-for-legal) gives a clear default. It tells Claude to mark up a contract at the smallest possible granularity, choosing the smallest edit that achieves the team's playbook position. The playbook is the set of contract positions the team has recorded in the plugin's configuration.

The reasoning is that a redline, the marked-up draft sent back to the counterparty, is a negotiation artifact and not a rewrite. For close calls the skill's rule of thumb is "When in doubt, smaller." For this manager, that means changing the offending words and leaving the rest of the paragraph as the supplier wrote it.